Tunde, a mobile developer, finishes signing in through his browser and switches back to the terminal expecting to work. The session ends instead with `Cloud gateway sign-in was not completed` and a note about a TLS certificate mismatch. His password was accepted, so he can't see what went wrong.

His company routes Claude Code through a Claude apps gateway, and Claude Code pins the fingerprint of that gateway's certificate. On the first request after sign-in, the gateway presented a certificate that didn't match the pinned fingerprint, so Claude Code kept no gateway credential. There are two usual causes: replicas behind one address that serve different certificates, or something on the network path that intercepts TLS. Tunde should send the message to the gateway's administrator, who fixes it by serving one certificate for the hostname. He then runs `/login` again.